**Can my code ask Claude Platform what a model's limits are, or do I have to read spec pages by hand?**

Your code can ask. The Models API lets you query a model's limits and capabilities programmatically, and that includes Claude Sonnet 5, whose model ID on the Claude API is `claude-sonnet-5`.

The published figures for Claude Sonnet 5 are a 1M-token context window, 128K tokens of maximum output on the synchronous Messages API, and text and image input with text output. A tool that lets users pick among Claude models, for example, can query the Models API for the chosen model instead of relying on details that someone copied into the source code.